Giving a Claude Managed Agents (beta) session access to stored secrets takes a store, its contents and a reference. Make the store, called a vault, with the SDK method `client.beta.vaults.create(...)`. Fill it using `client.beta.vaults.credentials.create(...)`, where the env var name in `secret_name` keys an environment-variable credential and the MCP server URL keys an MCP credential. Runtime substitution of secrets and refreshing OAuth tokens ahead of expiry are Anthropic's part. The reference is supplied at session creation through `vault_ids`:

```json
{ "vault_ids": ["vlt_..."] }
```